An Admin API key cannot be used to read a federation issuer, the Claude API's record of an external OIDC identity provider that an organization trusts. The credential that works is an OAuth access token, and that token needs the `org:admin` scope. This requirement belongs to Get Federation Issuer, the beta organization endpoint at `GET /v1/organizations/federation_issuers/{federation_issuer_id}`.